**Payload shape for sending text to a Managed Agents session with the Python SDK?**

*I planned to pass one dict with `content` set to a plain string. Is that the right form?*

Use lists in two places. For Claude Managed Agents (beta), the Python method is `client.beta.sessions.events.send`, which takes the session ID and an `events` argument holding a list of event objects, so a lone event goes in a one-item list. Inside a `user.message` event, `content` is a list of content blocks, and your text sits in a block whose `type` is `text`:

```python
client.beta.sessions.events.send(
    session.id,
    events=[
        {
            "type": "user.message",
            "content": [
                {"type": "text", "text": "Summarize the repo README"},
            ],
        },
    ],
)
```

A `user.message` either starts or continues the agent's work. If you're streaming the session's events, open the stream before sending, because it delivers only events emitted after it opens.